# Worked example: a Zoom Rivet sample that fails after copying

Suppose a developer follows a Zoom Rivet sample exactly and it still fails in their environment. They turn to "Rivet Common Issues", the troubleshooting guide in the Rivet SDK skill (`rivet-sdk`) of the partner-built Zoom plugin in Anthropic's knowledge-work-plugins GitHub repository. It lists symptoms and checks for five problems: sample parity mismatches, API-only mode confusion, multi-module runtime conflicts, OAuth install/callback failures, and webhooks that never reach handlers.

The developer's symptom is the one listed for sample parity mismatches, so they work through its three checks. They begin by normalizing the env key names to their own project's standard. Next they reconcile the assumptions in the sample's README with the current TypeDoc signatures. Finally they verify that the module's auth type is aligned, which means establishing whether it is Client Credentials, User OAuth or S2S.

Later the developer wants API-only behavior, so they disable the receiver:

```
disableReceiver: true
```

They still expect OAuth to work, and it fails. This second symptom matches a different entry, API-only mode confusion, which explains that the setting disables OAuth flow behavior. Because the developer wants OAuth and API-only behavior at the same time, they follow the guide's instruction for that case, which has two parts: use a receiver-compatible configuration, and relax webhook verification as documented.